The ad dashboard at Lena's plumbing business claims far more results than her customer records show, and she can't tell which to believe when planning next month.

In the gotchas file of the ad-manager skill, part of Anthropic's Small Business plugin, the "good" example for campaign ROI (return on investment) sets the two sources side by side. With sample data, it includes:

```
Paid social — Spring Tune-Up, USD 1,840 spent
  Platform reports 34 conversions
  CRM shows       19 leads tagged to it, 6 closed, USD 9,400 in jobs
  By the CRM      5.1x return, USD 307 per closed job
```

The platform's count looks better, the example explains, because it includes people who saw the ad and called later without clicking. Its advice is to steer by the CRM, the customer-tracking system, since that figure is the conservative one and is tied to money actually collected. For Lena, that means planning from her closed jobs.